**Q: Skills vs. MCP for Claude: who handles what?**

MCP handles connectivity and skills handle expertise. That is how Anthropic divides the work in its December 2025 article on skills and MCP servers.

Connectivity means secure, standardized access to external systems. A Model Context Protocol (MCP) server gives Claude the ability to reach tools and data in GitHub, Salesforce, Notion or a company's own internal APIs.

Expertise means the domain knowledge and workflow logic that turn raw tool access into reliable outcomes. A skill knows when to query a CRM, what to look for in the results, how to format the output, and which edge cases require different handling.